**Quick sanity check: fine to pass `reason_code` straight through to a customer-facing toast and save the same value in our database?**

Saving it is fine, but displaying it is not. In Claude Managed Agents, the `reason_code` that the `auto` policy attaches to `ask` and `deny` outcomes (values such as `high_risk` and `indeterminate`) exists for your client to branch on and to keep in audit records. It isn't text meant for end users, so choose your own wording for the toast based on the code. Give that branching a fallback as well. Your client should tolerate a `reason_code` it doesn't recognize, and the same goes for an unfamiliar `evaluation.type`, the field that names the policy.